**Decision guide: what should I do about my Claude directory listing?**

Anthropic launched its directory submission portal for Claude plugins on September 25, 2026. A plugin is a package of MCP connectors, Agent Skills, or both, and the Claude directory is where such extensions are listed. Find your situation below.

**You already have a skill, connector, or plugin on the Claude directory.** Leave it as it is. Anthropic's announcement stated: "If you have an existing skill, connector, or plugin on the Claude directory, you do not need to make any changes."

**You wonder whether standalone skills and connectors are going away.** Anthropic said they were not. Skills and MCP connectors would stay as building blocks, and the directory would go on listing them.

**You have a connector listing and want it to become a plugin.** Anthropic said developers would be able to turn a connector listing into a plugin in the future. The announcement described this as a later capability.

**You have something new to list.** Build the plugin and submit it through the directory submission portal. It is listed in the Claude directory once approved. Check your plan first, because the portal is open to developers on paid Claude plans.

**You want users of both Claude and Claude Code to find your work.** Anthropic said on September 25, 2026 that one discovery experience would roll out across the two products over the coming weeks.